A support-tools developer wants Claude to write a one-paragraph note about each help-article fragment so that search finds it more reliably. The note will be stored by a script, so she needs a reply with no preamble. The Claude Cookbook guide "Enhancing RAG with Contextual Retrieval" (September 13, 2024) has a prompt for this job, part of its Contextual Embeddings technique of adding context to chunks before embedding. In Python it reads:

```python
CHUNK_CONTEXT_PROMPT = """
Here is the chunk we want to situate within the whole document
<chunk>
{chunk_content}
</chunk>
Please give a short succinct context to situate this chunk within the overall document for the purposes of improving search retrieval of the chunk.
Answer only with the succinct context and nothing else.
"""
```

She fills it with `CHUNK_CONTEXT_PROMPT.format(chunk_content=chunk)` and sends it after a block holding the whole article in `<document>` tags. The prompt states the purpose, search retrieval, and its last line asks for the context alone.